Capital accounts, capital calls, distributions and financial statements are four kinds of fund record that eight tools cover in pairs, each with a singular get name and a plural list name:

```
get_capital_account      list_capital_accounts
get_capital_call         list_capital_calls
get_distribution         list_distributions
get_financial_statement  list_financial_statements
```

These tools come with the AngelList plugin in the Claude marketplace, a plugin for fund managers that runs on AngelList MCP (Model Context Protocol).